**I assumed the Unthread plugin for Claude only had tools for pulling up conversations. Is that all it comes with?**

No, conversation tools are only two of the six that the Unthread plugin for Claude provides. Its Claude marketplace listing shows this full set:

- `get_current_user`
- `list_conversations`
- `get_conversation_by_id`
- `get_time_series_analytics`
- `list_custom_fields`
- `get_custom_field`

The two with "conversation" in their names are `list_conversations` and `get_conversation_by_id`. Of the remaining four, two name custom fields (`list_custom_fields` and `get_custom_field`), one names time series analytics (`get_time_series_analytics`), and one names the current user (`get_current_user`). Unthread's listing, at claude.com/marketplace/plugins/unthread, carries the tagline "Manage and automate your support tickets".